# Questions and Answers: What Goes into CLAUDE.md for Claude Code

**Does CLAUDE.md have to be written from a blank page?**
No. CLAUDE.md is the file of repo context that Claude reads as a session opens, and Claude Code can draft it. Running `/init` in the repo has Claude generate an initial version based on what it finds there.

**What format does a finished file take?**
The example in Claude Academy's AI-native SDLC playbook, made for an insurer's customer portal, is ordinary markdown. Its short bullets sit under four headings: Commands, Conventions, Architecture, and Things Claude gets wrong.

**What counts as a convention?**
In that example, the Conventions section records languages, frameworks and team rules:

```markdown
## Conventions
- claims-api is Python 3.12 and FastAPI. portal is TypeScript and React.
- Every endpoint needs a test in claims-api/tests.
- Dates cross the API as ISO 8601, never as formatted text.
```

**How much architecture does the example describe?**
Three bullets cover it. One says what the directories hold: `portal/` is the customer site, `claims-api/` is its backend, and `intent/` stores the planning files for each change. The other two concern claims-core, the older internal system that holds the claims:

```markdown
- Only claims-api talks to claims-core. The portal never calls it.
- claims-core allows 50 requests a second. Cache reads; never poll it.
```

The first settles which component may call which system, and the second states a rate limit along with how to respect it.

**When does a mistake get added to the file?**
A useful working rule sets the threshold at two. After Claude makes the same mistake a second time, the team puts the correction into CLAUDE.md.